**Tuning a Zoom RTMS connection**

Tuning a Zoom RTMS connection is optional, and the partner-built Zoom plugin for Claude, in the GitHub repository anthropics/knowledge-work-plugins, gives seven environment variables for it in its RTMS reference. By name they fall into three groups. The connection group has three: `RTMS_CONNECTION_TIMEOUT_MS`, `RTMS_CONNECTION_MAX_ATTEMPTS` and `RTMS_CONNECTION_RETRY_DELAY_MS`. The reconnect group has two, `RTMS_RECONNECT_MAX_ATTEMPTS` and `RTMS_RECONNECT_BASE_DELAY_MS`. The keepalive group also has two, `RTMS_KEEPALIVE_INTERVAL_MS` and `RTMS_KEEPALIVE_TIMEOUT_MS`.